Lena consults for three companies on Claude Enterprise plans, each configured differently. All three want one conversation that covers questions and hands-on file work, and she needs a checklist for each.

The setting is Chat and Cowork unified, and the steps depend on the starting point:

- **The client with Chat only** turns on Chat and Cowork unified. It doesn't need to enable Cowork or Cowork in the cloud separately.
- **The client with Cowork only** turns on the Chat capability first, then Chat and Cowork unified. The same order applies to an organization with Cowork plus Cowork in the cloud.
- **The client with Chat and Cowork** checks that Cloud code execution and file creation is on, then turns on Chat and Cowork unified.

Cloud code execution and file creation must be on in all three cases.